**Q: I put some Claude Desktop settings in the per-user registry on Windows, then added one machine-wide value, and now the per-user ones seem to do nothing. What's going on?**

That is how the two levels interact. Administrators on Team or Enterprise plans deploy Claude Desktop settings on Windows with Group Policy or Intune policies, either machine-wide (HKLM, the recommended level) or per-user (HKCU). When both are configured, machine-level settings take priority.

The effect is broader than a key-by-key override. While `HKEY_LOCAL_MACHINE\SOFTWARE\Policies\Claude` holds any value, Claude Desktop doesn't read `HKEY_CURRENT_USER\SOFTWARE\Policies\Claude`. Your single machine-wide value is therefore enough to make the app skip the per-user policies. To have those settings apply, set them under the machine-wide key as well.